A support assistant built on the Claude API might move from diagnosing a problem to drafting a reply, and it can keep its prompt cache through that shift. The condition is that the tool list remains identical, since any change to tools, which render first, discards the whole cache. The shift is then expressed either as content in a message or through a call to a tool whose job is recording the transition. These are the two recommended ways to implement modes.